A marketing agency on Claude Enterprise wants an admin page showing every recurring job that staff have set Claude to run, with a history of who added or removed each one. The developer searches the Compliance API for an inventory call and finds none.

No Compliance API endpoint lists an organization's Cowork scheduled tasks or Claude Code cloud scheduled tasks. The Activity Feed, the log of who did what and when, also doesn't record a user creating, editing, or deleting one.

Runs offer a partial view. Cloud runs of Cowork tasks appear as remote sessions, and a session's `scheduled_task_id` field identifies the task whose run started it. Claude Code runs are cloud sessions that the session endpoints usually don't return. Deleting a task also deletes the sessions that its runs started, and deleted remote sessions can't be recovered, so the agency should export transcripts it wants beforehand.